**Q: Does data retention change a local session's `updated_at` the way it changes `created_at`?**

No. In the Claude Compliance API, a local session's `updated_at` is the timestamp (RFC 3339, UTC) of its last retained inference call, and it is always at or after `created_at`, the time of the first retained call.

When a session's activity spans the retention boundary of the child organization it belongs to, calls older than the boundary are no longer reflected. Retention removes only the oldest calls, so `created_at` is affected while `updated_at` is unaffected until the entire session has aged out. Keep in mind that the list endpoint, `GET /v1/compliance/apps/sessions/local`, reports `updated_at` as a lower bound.